**Is single sign-on on, and is it required?**

Having single sign-on (SSO) switched on and having it required are separate questions for a Claude organization, and the requirement is further split between Claude and the Claude Console. The effective settings returned by the Claude Compliance API (`GET /v1/compliance/organizations/{organization_id}/settings`) answer each one. A requirement on every verified domain shows up as `sso_claude_ai_enforced` for Claude ("Require SSO for Claude") and as `sso_console_enforced` for the Console ("Require SSO for Console"). Whether SSO is on at all is `sso_enabled`.